A fantasy role-playing game uses Claude Fable 5.1 as its narrator. Each player move resends 200,000 tokens of unchanging world lore, which costs $2.00 per move at the $10 per million token (MTok) input price.

Prompt caching addresses this: the lore is written to a cache and later requests read it at a lower rate. On Claude Fable 5.1 the prices are:

| Operation | Rate | 200,000 tokens |
| :-- | :-- | :-- |
| 5-minute cache write | $12.50 / MTok | $2.50 |
| 1-hour cache write | $20 / MTok | $4.00 |
| Cache read | $0.25 / MTok | $0.05 |

Rapid combat turns suit the 5-minute write, while players who pause for longer make the 1-hour write worth pricing out. The read rate is 2.5% of this model's base input price, and that percentage differs by model.